`fromDate` and `toDate` set an explicit date range in a TRES Finance ledger URL, each in `YYYY-MM-DD` format. According to the tres-ledger-link skill in the TRES Finance plugin for Claude Code, they must appear alongside `dateType=Custom%20date` or with `dateType` left out entirely. Pairing them with `Last%2030%20days` or `All%20time` is never allowed. A valid April 2026 range from the skill's examples reads:

```
?fromDate=2026-04-01&toDate=2026-04-30&dateType=Custom%20date
```